The `/chronology` skill of the litigation-legal plugin, in Anthropic's anthropics/claude-for-legal repository, looks for documents in a fixed order. Paths the user provided during the session come first, the default matter folder second, and the sources declared in the plugin's `CLAUDE.md` configuration file last. From every source it can read, the skill extracts dated events. A source it cannot reach is recorded under Gaps. Duplicate events are then merged, and each merged event keeps a list of the sources in which it appeared.